**I've sat through plenty of courses that were all theory. Does AI Fluency for Scientists leave me with anything I can use in my research afterward?**

Yes. Learners in AI Fluency for Scientists, a beta course on Claude Academy, build three things. One is a workspace where Claude already knows your research, so you can stop explaining it. Another is an agent that finds the new papers in your field and reports to you every week. The last is a five-task benchmark that shows whether a newly released model is better at your own work, which is useful because public model scores say little about the tasks you care about.